**Am I right that the quarterly review pack in the Chronograph GP plugin for Claude is just a summary at fund level, with nothing on individual companies?**

No, it covers the companies too. The `chronograph-fund-quarterly-review-pack` component generates a consolidated quarterly review pack with two parts. The first is the fund-level summary you have in mind. The second is a one-pager section for every portfolio company in the fund, so a fund with twelve portfolio companies would get twelve such sections. The pack is built from Chronograph data, and its scope is a single fund.